What to do after starting Claude Code with `claude` depends on which login screen opens, if your organization routes traffic through an LLM gateway (its own proxy to the model provider). For most screens there are two options, which are asking the administrator how to sign in or setting up the gateway connection manually. One screen needs only the Enter key followed by a company account sign-in, and it is titled **Sign in to your organization's gateway**.